Real estate, mortgage, insurance, lending and appraisal are the five workflows named in a Claude marketplace listing that offers property data and analytics. The list is left open, since other workflows are said to be covered too, and the intelligence on offer is described as still expanding. These claims are Cotality's own, made about Cotality's MCP server.